**Where exactly does the accumulator plug into the stream pipeline? I've used Java streams for years but this is my first Claude integration.**

It plugs in through `peek`. With the Anthropic Java SDK there are three steps: create a `MessageAccumulator` (the helper that assembles the final message from events), pass it every event with `.peek(accumulator::accumulate)` directly on `streamResponse.stream()`, and call `accumulator.message()` once the stream has finished.

```java
MessageAccumulator accumulator = MessageAccumulator.create();
try (StreamResponse<RawMessageStreamEvent> streamResponse = client.messages().createStreaming(params)) {
    streamResponse.stream()
        .peek(accumulator::accumulate)
        .flatMap(event -> event.contentBlockDelta().stream())
        .flatMap(deltaEvent -> deltaEvent.delta().text().stream())
        .forEach(textDelta -> System.out.print(textDelta.text()));
}
Message message = accumulator.message();
```

Watch the last line: `message()` throws unless the stream was read to its end, so it won't return a partial `Message` if you stop early. For `client.beta().messages()`, use `BetaMessageAccumulator`.